Imagine that a long report from Claude Sonnet 5.6 broke off partway and you want the rest. Sending the partial text as the closing assistant turn fails with a 400 error, since this model doesn't accept assistant prefill and needs the conversation to end with a user message. Tell the model what happened in a new user message: "Your previous response was interrupted and ended with `[previous_response]`. Continue from where you left off." That user-turn continuation replaces the continuation prefill.